**The Claude Tag prompt for seeing a pull request through CI**

The watch prompt tells Claude Tag which pull request to follow and how to report on its CI in Slack:

```text
@Claude watch PR #482 in acme/data-pipeline. When CI finishes, post the result here, and tag me if anything failed.
```

The number `#482` and the repository `acme/data-pipeline` are examples to replace with your own. The clause "tag me if anything failed" is the filter. Green runs land quietly in the thread, and only a failure interrupts you.